**Q: With fallback credit my retry shows cache reads where I expected writes. Doesn't that mean nothing got cached on the new model, and my next turn will pay for the write?**

No, the cache is still written on the retry. Fallback credit, a Claude Platform beta (`fallback-credit-2026-07-01`) for retrying a refused request on another model, changes only the bill. It lowers `cache_creation_input_tokens` and raises `cache_read_input_tokens` by the same amount in the retry's `usage`, so those tokens are charged at the read price. The write to the fallback model's cache happens regardless of how the tokens are reported, which means the next turn on that model can read the cached prompt.